The plugin inventory returned by `GET /v1/organizations/plugins` in the Claude Enterprise Plugins API has one omission and one possible surprise. Plugins published by Anthropic are omitted, and the Analytics APIs report their usage. The surprise is that entries can appear which none of the organization's pipelines created, since claude.ai lets members and administrators add plugins too.